On a continuous integration bot, the agent asks the team's Go service to run the test suite, and the service ends up with a one-line summary. The developer assigns that string directly to the reply's content field, and the compiler rejects it with a type mismatch.

The field expects a list of content blocks. In Claude Managed Agents, the reply to a custom tool call (a tool the application runs itself) is built in the Go SDK with `anthropic.BetaManagedAgentsUserCustomToolResultEventParams`, a beta type. Its `Content` is a slice of `anthropic.BetaManagedAgentsUserCustomToolResultEventParamsContentUnion`. Plain text is supplied through the union's `OfText` variant, which points to an `anthropic.BetaManagedAgentsTextBlockParam`:

```go
result := &anthropic.BetaManagedAgentsUserCustomToolResultEventParams{
    CustomToolUseID: "sevt_abc123",
    Content: []anthropic.BetaManagedAgentsUserCustomToolResultEventParamsContentUnion{{
        OfText: &anthropic.BetaManagedAgentsTextBlockParam{Text: "All 42 tests passed."},
    }},
}
```

The summary string belongs in `Text`, and `CustomToolUseID` is the ID of the `agent.custom_tool_use` event that asked for the test run. The bot delivers the result with `client.Beta.Sessions.Events.Send`.